**Q: Does Anthropic's Small Business plugin have anything on finding grants and government contracts, or does it only help with the writing?**

It covers finding them too. The Small Business plugin lives in the GitHub repository anthropics/knowledge-work-plugins, and its grant-rfp-writer skill includes a reference file named `opportunity_sources.md`. That file deals with two things: where federal contract and grant opportunities are posted, and how to filter a daily feed of postings down to the few worth reading. Its own opening line puts it this way: "Where opportunities live, and how to filter a daily feed down to the few worth reading." The full path in the repository is `small-business/skills/grant-rfp-writer/reference/opportunity_sources.md`.